One "sort by" dropdown sits above both the token table and the spending table in a crowdfunding site's internal tools. The developer wired the same options to each and now has to check which ones are valid.

The Usage and Cost Analytics API (beta) ranks rows with `order_by`, largest first by default, and each endpoint has its own list:

| Endpoint | Default | Other values |
|---|---|---|
| `GET /v1/organizations/analytics/usage` | `total_tokens` | `output_tokens`, `uncached_input_tokens`, `requests`, `time` |
| `GET /v1/organizations/analytics/cost` | `amount` | `list_amount`, `time` |

Only `time` appears in both. The dropdown therefore needs two option sets. "Most requests" belongs to the token table alone, because the cost endpoint doesn't rank by `requests`. "Highest list price" belongs to the spending table. In Python:

```python
import anthropic

client = anthropic.Anthropic()

rows = client.beta.organization.analytics.cost.list(
    starting_at="2026-09-01T00:00:00Z",
    ending_at="2026-10-01T00:00:00Z",
    group_by=["model"],
    order_by="list_amount",
)
```